WooCommerce Customer Support by Chatway is a plugin in the Claude marketplace on claude.com. Its stated purpose is to manage WooCommerce customer support and sales inquiries with AI. The marketplace page offers an "Add to Claude" link for the plugin and directs readers to https://chatway.app to learn more. The plugin works with Chatway conversations and has no direct access to live orders.